The owner of a garden supply business tells her contractor, Diego, that shoppers hate waiting on hold and should be able to book a time for someone to ring them. Diego wants the shortest route to that screen in the Android app.

The scheduled callback pattern in the Android Contact Center examples of the partner-built Zoom plugin (anthropics/knowledge-work-plugins on GitHub) takes three calls: get the service, initialize it, fetch the UI.

```kotlin
val service = ZoomCCInterface.getZoomCCScheduledCallbackService()
service.init(
    ZoomCCItem(
        apiKey = callbackApiKey,
        sdkType = ZoomCCIInterfaceType.SCHEDULED_CALLBACK,
        serverType = CCServerType.CCServerWWW
    )
)
service.fetchUI()
```

This example adds no listener and never calls `login()`, which makes it shorter than the chat pattern in the same file, where both appear. Its `ZoomCCItem`, the settings object passed to `init`, identifies the service by `apiKey`, so Diego supplies `callbackApiKey` where chat and video would supply an `entryId`.